**With Novus generating code fixes, has Pendo basically turned into a coding agent company?**

No. Zain Lakhani, Pendo's Chief AI Officer, said the company learned pretty quickly that it is not a coding agent company and does not want to be one. For Novus, its product that detects and fixes usability issues, Pendo offloads the bulk of the intelligence onto a cloud agent and leaves the coding and reasoning to Claude. What Pendo injects is its own expertise: how to instrument product analytics for a rapidly evolving product, the best way to use that data, and what good product usage looks like. Lakhani said Pendo then leans on Claude's intelligence "for the heavy lifting."